Vague warnings about a vendor bill get ignored, so a reported mismatch should carry four things: the dollar impact, the two figures that disagree, the invoice number and the vendor. One sample wording shows all four: "Johnstone inv 4471: billed 12 filters, receiving ticket shows 8. USD 84 over. Nothing was signed for the other 4." Both the rule and the sample are given to Claude by ap-processor, the vendor-bill skill in Anthropic's small-business plugin.